**Domain lists on the Managed Agents toolset: three stricter rules**

`allowed_domains` and `blocked_domains` restrict the hosts of `web_search` and `web_fetch` in both the Messages API and Claude Managed Agents (beta), but Managed Agents tightens size and format:

- **Size:** no list may exceed 64 domains.
- **Paths:** a domain listed for `web_fetch` cannot include a path.
- **Characters:** each domain must be ASCII, with internationalized names written in `xn--` (Punycode) form.

On the third point, the Messages API accepts Unicode entries while recommending against them.